Halfway through untangling a major version bump from a dependency bot, Claude went quiet and left a comment about money. Oleg, who owns the backend, also notices that the cost came in slightly above the figure his team configured.

This is how PR Steward, the Claude feature that attempts to fix failing checks, handles the spending limit on a listed bot's pull request. That limit is $10 unless `max_usd_per_pr` sets another number from 5 to 50. At the limit, PR Steward stops on that pull request and says so in a comment. Spend can pass the limit before it stops, which explains the overage.

If the upgrade is worth more effort, a person with write access, such as Oleg, can start PR Steward again. It then has the full limit available.